**`anthropic-version` and `anthropic-workspace-id` on the batch results endpoint**

`anthropic-version` and `anthropic-workspace-id` are the two headers defined for the Claude API's Retrieve Message Batch results endpoint, `GET /v1/messages/batches/{message_batch_id}/results`. Both take string values, and both are optional. A call on Claude Platform on AWS can send the two together:

```bash
curl https://aws-external-anthropic.$AWS_REGION.api.aws/v1/messages/batches/$MESSAGE_BATCH_ID/results \
    -H 'anthropic-version: 2026-10-21' \
    --aws-sigv4 "aws:amz:$AWS_REGION:aws-external-anthropic" \
    --user "$AWS_ACCESS_KEY_ID:$AWS_SECRET_ACCESS_KEY" \
    -H "x-amz-security-token: $AWS_SESSION_TOKEN" \
    -H "anthropic-workspace-id: $ANTHROPIC_AWS_WORKSPACE_ID"
```